On an older laptop, a contractor notices that a fix from Claude never arrived on GitHub. His Claude Code session shows `gh couldn't say where the pull request's head and base stand`.

He had a watch running, which is Claude's ongoing work on a pull request after `/ship` or `/steward`. The message means that Claude Code refused one of Claude's pushes. The underlying error belongs to `gh`, the GitHub CLI, and he can see it from his shell:

```bash
gh pr view
```

On Claude Code versions before v2.1.331, one possible cause is a GitHub CLI older than 2.63. He checks that in the shell too:

```bash
gh --version
```

If the version is too old, he updates the GitHub CLI and then types `/steward` in Claude Code to start the watch again.